**`environment_id` in Amazon Bedrock create-session requests**

`environment_id` is a required string in the body of `POST /anthropic/v1/sessions`, the beta endpoint that creates a Claude Managed Agents session on Amazon Bedrock. It holds the ARN of the sandbox where the session's built-in tools run. The value begins with `arn:`, is limited to 2048 printable ASCII characters, and may contain neither a space nor a `#`. The pattern it must match is:

```
^arn:[!-"$-~]*$
```